Turning the webhook demo's agent file and environment file in anthropics/claude-quickstarts into real resources calls for two tools: `jq` and version 2.0 or later of the `ant` CLI. A plan is displayed first, and the agent and the environment are created after the reader approves it. Their IDs are then written to the lockfile `claude-lock.json`. One command, issued from inside `webhook-demo/`, does all of this:

```sh
ant apply .
```